The place where you manage your organization decides how you get a new management key to take over from an old one. Teams working in the Claude Console (`platform.claude.com`) follow the ordinary steps for a new Console Admin API key. Teams on Claude Enterprise (`claude.ai`) sign in to claude.ai and follow the ordinary steps for a new Enterprise Admin API key, copying the secret that starts with `sk-ant-api01-` and is shown only once. A key that must work across all organizations under a parent organization is handled under Centralized Management instead.